**Q: While my Claude Managed Agents team is running it feels like a black box. Can I watch the orchestrator hand work to its workers as it happens, or do I have to wait for the end?**

You can follow delegation live on the session event stream. In a multiagent session, three events trace it: `thread_created`, `thread_message_sent` and `thread_message_received`. With the Python SDK, which exposes sessions under the beta namespace, open the stream and inspect each event's type:

```python
with client.beta.sessions.events.stream(session.id, betas=BETAS) as stream:
    for ev in stream:
        print(ev.type)
        if ev.type == "session.status_idle":
            break
```

`BETAS` is your list of beta flags, and `session` is the team's session. The Claude Cookbook orchestrator-pattern notebook follows its delegations through these three events.